**Q: I saw a table of nine transcription languages for the Zoom Meeting SDK on Windows, English through Korean. That's everything supported, isn't it?**

No, that table is not presented as the complete set. The Zoom plugin's Windows Meeting SDK captions guide describes IDs 0 (English) through 8 (Korean) as common language IDs. To get the full list of languages supported for the meeting, the guide points to two methods: `GetAvailableSpokenLanguageList()` for the languages that can be spoken and `GetAvailableTranslationLanguageList()` for the languages available for translation. The spoken language is set with `SetMeetingSpokenLanguage()`, and the translation language is set with `SetTranslationLanguage()`.